**So Claude does image generation now?**

No. The visuals that Claude builds inside its chat answers are diagrams, charts and tools, and they are not image generation. The practical difference is that you can often operate them. An inline visual may come with sliders, draggable points, buttons and even sound, so you can change something, click it or hear it while you read Claude's explanation. Interactivity is common but not guaranteed, and some visuals arrive static. The feature is in beta on all plans, on claude.ai on the web and in the Claude desktop apps, and it is not yet on mobile.